**I'm an Owner on our Enterprise plan and set Domain allowlist to None. That stops Claude Science plugins from making web requests, doesn't it?**

Not necessarily. On Claude Team and Enterprise plans, an Owner sets **Domain allowlist** in **Organization settings > Capabilities**, but two toggles on that same page matter as well: **Allow network egress** and **Allow plugin-listed web requests**.

When both toggles are on, code running in the cloud can make the requests that a member's plugins list, and that holds even with **Domain allowlist** at **None**. So **None** alone doesn't block those plugin-listed requests while both toggles stay on.